Cheaper prompt cache reads and more recent knowledge are two things that separate the current Sonnet model from Claude Sonnet 5. Reading from the cache costs 10% of base input price on Claude Sonnet 5 and half that share, 5%, on the newer model, whose knowledge is reliable through Oct 2026 rather than Jan 2026. The newer model is Claude Sonnet 5.6. It also always uses adaptive thinking (the model chooses how much to think), and a Claude API request that omits `effort` gets `medium` where Claude Sonnet 5 would get `high`.